The scope `write:claude_tag` gives an Enterprise Admin API key two ways to widen Claude's network access through the Claude Tag API (beta, Claude Enterprise organizations only). The key can add allow entries, which let Claude reach new hosts, and it can delete block entries, which refuse Claude's requests to a host. Who added an entry makes no difference. The exception is a read-only block entry, which the API can't delete. Limit the number of people who hold a key with this scope.